Sofia manages software for a marketing agency. Her staff should have the assistant in spreadsheets and slide decks, and she does not want it in their email. She opens the generated XML looking for a mail entry to delete and cannot find one.

There is nothing to remove. In Anthropic's `claude-for-msft-365-install` plugin, the Claude Office add-in has two manifests. The `office` host argument of `build-manifest.mjs` produces `manifest.xml` for Excel, Word and PowerPoint, and the `outlook` host argument produces a separate file, `manifest-outlook.xml`. Outlook has its own template because Microsoft's `MailApp` schema is distinct from the `TaskPaneApp` schema that Excel, Word and PowerPoint share.

To deploy for Excel and PowerPoint without Outlook, Sofia runs the `office` build and never generates the Outlook file.